**Removing a domain from a Claude Tag bundle**

A `BetaClaudeTagDeletedBundleDomain` is what comes back after one domain is deleted from a Claude Tag bundle. The request behind it is DELETE /v1/organizations/claude_tag/bundles/{bundle_id}/domains/{domain_id}. Developers using the Anthropic TypeScript SDK trigger this through the beta `delete` method on `bundles.domains`, giving the ID of the domain as the first argument:

```ts
client.beta.organization.claudeTag.bundles.domains.delete(domainID, { ...params })
```